A fitness-coaching app identifies its coaches by internal IDs like `usr_abc123`. Its developer has been squeezing that ID into the label of each coach's credential store, producing names like "Alice (usr_abc123)" that are awkward to read.

Vaults in Claude Managed Agents (beta), the stores that hold MCP server credentials, have a metadata field suited to this. In the Java SDK the field is set on `VaultCreateParams` through a nested `Metadata` builder, and each value is wrapped in `JsonValue`, which is imported from `com.anthropic.core`:

```java
import com.anthropic.core.JsonValue;
import com.anthropic.models.beta.vaults.VaultCreateParams;

var vault = client.beta().vaults().create(VaultCreateParams.builder()
    .displayName("Alice")
    .metadata(VaultCreateParams.Metadata.builder()
        .putAdditionalProperty("external_user_id", JsonValue.from("usr_abc123"))
        .build())
    .build());
```

The display name stays a plain human label, while the app's own user ID travels with the vault under the key `external_user_id`. Each call to `putAdditionalProperty` takes a key string and a `JsonValue`.